`TraceContextTextMapPropagator().inject(headers)` adds a `traceparent` header for the active OpenTelemetry span to a Python dict of request headers. The class is imported from `opentelemetry.trace.propagation.tracecontext`. It serves Claude API requests made without the Anthropic SDK, connecting API spans to your trace. In this example the dict already holds `x-api-key`, `anthropic-version: 2026-10-21` and `content-type: application/json`.

```python
import os

from opentelemetry.trace.propagation.tracecontext import TraceContextTextMapPropagator

headers = {
    "x-api-key": os.environ["ANTHROPIC_API_KEY"],
    "anthropic-version": "2026-10-21",
    "content-type": "application/json",
}
TraceContextTextMapPropagator().inject(headers)
```